**Tool reference: the Print.com connector for Claude**

The Print.com connector for Claude, from Print.com BV, provides eight tools. A tool is a named function that Claude can use during a conversation. The table groups the tools by the subject that each name refers to.

| Subject | Tools |
|---|---|
| Catalogue | `list_products`, `get_product_info`, `get_product_presets` |
| Add-ons | `get_product_accessories` |
| Price | `get_product_price` |
| Shipping | `get_shipping_possibilities` |
| Sharing | `get_product_share_url` |
| Orders | `get_orders` |

**Catalogue.** Users can browse all the products that their Print.com account has available. Product details include the full set of configuration options for each SKU, short for stock-keeping unit, which identifies an individual catalogue product. Ready-made presets give a project somewhere to begin.

**Add-ons and finishing.** Configuration reaches as far as a product's finishing options. Relevant accessories and add-ons can be found for any product and added to it.

**Shipping.** When a user asks about delivery, the connector shows the shipping options that are available. Four pieces of information come with each option:

- the carrier
- the service
- the price
- the delivery date

Seven of the eight names begin with `get_`, and `list_products` is the exception. Five begin with `get_product_`: `get_product_accessories`, `get_product_info`, `get_product_presets`, `get_product_price` and `get_product_share_url`. The two remaining `get_` tools are `get_orders` and `get_shipping_possibilities`.